The bookkeeper for a small furniture retailer is preparing next month's cash forecast. Developers have just launched a Claude-powered room-styling helper on Claude Platform on AWS, and she asks how much to load in advance, what minimum they agreed to, and which vendor will send the invoice.

Nothing is loaded in advance. Claude Platform on AWS bills through AWS Marketplace, and usage is expressed in Claude Consumption Units (CCUs). Metering happens hourly. Invoicing happens monthly in arrears, meaning after the usage, and the charge appears on the company's AWS bill.

Despite the name, a CCU is not a prepaid credit. There is no CCU balance to watch or refill, and there is no CCU commitment to meet. For tracking, AWS Cost Explorer shows the aggregated CCU line item, while the **Cost** page in the Claude Console breaks costs down by model and workspace.